The `input_tokens` value returned by the Claude API token counting endpoint, `messages/count_tokens`, is an estimate. In some cases, creating the message with the same inputs uses a number of input tokens that differs from it by a small amount. The count serves for planning rate limits, costs, model routing and prompt length, but it is not guaranteed to match the final number exactly.